Once the frontmatter, system prompt and trigger scenarios of a Claude Code plugin agent are written, three tasks remain. The agent is run through `scripts/validate-agent.sh` for validation, its triggering is tried against real scenarios, and it is then written up in the README of the plugin that contains it. In that order, these tasks make up the final three steps of the implementation workflow in the agent-development skill, part of the plugin-dev toolkit.